Subscribing to a meeting's raw data is the last of four steps for a Windows app using Zoom's Meeting SDK. Ahead of it the app initializes the SDK (InitSDK), authenticates with a JWT (AuthSDK), and joins the meeting (JoinMeeting). Two of these steps report back through callbacks: OnAuthComplete for authentication and onInMeeting for joining. The partner-built Zoom plugin's `zoom-meeting-sdk-windows` skill calls this sequence the SDK's core workflow.